Turning a device code into Zoom tokens requires the app's credentials: the Client ID and Client Secret are joined as `CLIENT_ID:CLIENT_SECRET`, base64-encoded and placed in an `Authorization: Basic` header. The form-urlencoded body holds the `device_code` and `grant_type=urn:ietf:params:oauth:grant-type:device_code`, and the device POSTs it to `https://zoom.us/oauth/token`. In the Zoom plugin's OAuth flows guide (anthropics/knowledge-work-plugins), this is the polling request of Zoom's Device Authorization Flow, with these headers:

```javascript
headers: {
  'Authorization': `Basic ${Buffer.from(
    `${process.env.ZOOM_CLIENT_ID}:${process.env.ZOOM_CLIENT_SECRET}`
  ).toString('base64')}`,
  'Content-Type': 'application/x-www-form-urlencoded'
}
```